**Fine-grained tool streaming changes validation, not events**

Fine-grained tool streaming, set per tool through `eager_input_streaming` on the Claude API, delivers tool input as Claude generates it. The wire format matches standard tool-use streaming: `input_json_delta` events carry `partial_json` fragments, and the client starts an empty string, appends each fragment and parses when the block stops. That accumulation contract applies with the field on or off. The one difference is what can be assumed afterward. Because the server streams fragments without validating them, the joined string might not be valid JSON.